The BILL integration for Claude provides ten tools, and their name prefixes sort them into three groups. Six tools begin with `payables_`, two begin with `receivables_`, and two begin with `spend_`. These prefixes match the three areas the Claude marketplace listing says the integration covers: payables, receivables and spend.